**I just inherited responsibility for MCP on our staff machines and honestly have no idea where to begin. What comes first?**

Start with two things. The first is an inventory of client configurations across your fleet. Model Context Protocol (MCP) client configuration files live in known locations on each platform, so endpoint management tooling can collect them and show which local servers people run. The second is a short allowlist of approved servers. Once both exist, treat everything that falls outside both the inventory and the allowlist as you would any unapproved software. Local MCP servers are ordinary software installed by users, so your existing endpoint and software governance applies to them.